Millennium's AI lab was, as of August 2026, the place where the investment firm's digital risk analyst was being built. Millennium's own risk experts were building the analyst, an AI teammate for risk managers that is powered by Claude. Two groups from Anthropic, its research team and its applied AI team, were working alongside them in the lab.